# Glossary for Claude Managed Agents on Amazon Bedrock (beta)

**AgentCore Runtime.** Amazon Bedrock AgentCore Runtime is the service that runs an agent's built-in tools in the developer's AWS account. Every session receives a container of its own.

**Agents, sessions and memory stores.** These are the three Claude Managed Agents resources that the SDK supports on Amazon Bedrock. In Python they are `client.beta.agents`, `client.beta.sessions` and `client.beta.memory_stores`. TypeScript differs in the third, which is `client.beta.memoryStores`. The general Claude Managed Agents guides sometimes show other names, and on Amazon Bedrock these take precedence.

**`bedrock:` IAM actions.** Claude Managed Agents has IAM actions of its own under the `bedrock:` prefix.

**`BedrockAgentCreateParams`.** This is the parameter type for creating an agent on Amazon Bedrock. The Bedrock resources have dedicated parameter types like this one, and each type shows the fields of its request. Some languages spell it out differently:

- C#: `Anthropic.Models.Beta.Bedrock.Agents.BedrockAgentCreateParams`
- Go: `anthropic.BetaBedrockAgentNewParams`
- Java: `com.anthropic.models.beta.bedrock.agents.BedrockAgentCreateParams`

**EventBridge Scheduler.** Amazon EventBridge Scheduler is the AWS service that can start Claude Managed Agents sessions on a schedule.

**Session role.** A session runs as an IAM role. The permissions that this role needs are not the same as those of the signing role.

**Signing role.** This is the IAM role whose credentials sign requests to Amazon Bedrock. AWS's guide to Claude Managed Agents lists the permissions for it and for the session role.